An operations director at a regional grocery chain oversees three groups who all want AI help with the same company data. Her developers want to build applications, her analysts want to automate repetitive workflows, and her store managers just want answers from sales figures. She wonders whether one product on the Claude Marketplace is meant for all three.

Snowflake is listed there as an "AI Data Cloud" product, labelled "Powered by Claude." The listing describes Snowflake as a data and AI platform whose users are developers, analysts and business teams, and it names their uses as building AI applications, automating workflows and answering questions from data. Those three audiences and three uses correspond to her three groups. The listing sums up its purpose in one line: "Put accurate, governed AI to work on your enterprise data."